**Trying the bootstrap server on your own machine with a fake token**

A developer can exercise the Claude in Office `/bootstrap` endpoint locally with a fake token instead of one from a real Entra tenant. In Anthropic's Python reference server, this means installing requirements, using `dev-tenant` as the tenant ID, generating a token for a sample user and group, and launching the app with `DEV_JWKS_PATH=dev_jwks.json`, a setting that must stay out of deployed environments. The token comes from `mint_dev_token.py`, here with user `alice` in group `investment-banking`.

```bash
pip install -r requirements.txt
export TENANT_ID=dev-tenant
TOKEN=$(python mint_dev_token.py --oid alice --group investment-banking)
DEV_JWKS_PATH=dev_jwks.json python app.py &
```